Slack displays a workspace ID such as `T01ABCD2EFG` and a channel ID such as `C05HJKL6MNP`, and those two values are enough to look up the channel's Claude Tag `id`. Pass the first as `slack_workspace_id` and the second as `slack_channel_id`, then read the `id` from `data`. If `data` comes back with nothing in it, set up the channel before going further. The lookup is the `slack_channels` request of the Claude Tag API (beta, Claude Enterprise plan):

```
GET https://api.anthropic.com/v1/organizations/claude_tag/slack_channels?slack_workspace_id=T01ABCD2EFG&slack_channel_id=C05HJKL6MNP
```